**Q: My logger reads `body["type"]` on failed Claude API calls and always prints "error". Where's the useful part?**

It is one level down. The top-level `type` of a Claude API error response is `"error"`. The specific error type and the explanation sit inside the nested `error` object, as `type` and `message`, while `request_id` is at the top level:

```json
{
  "type": "error",
  "error": {
    "type": "invalid_request_error",
    "message": "max_tokens: Field required"
  },
  "request_id": "req_011CSHoEeqs5C35K2UUqR7Fy"
}
```

With the body parsed into a Python dictionary, log these three values instead:

```python
print(body["error"]["type"], body["error"]["message"], body["request_id"])
```

For the response above, that prints `invalid_request_error`, then `max_tokens: Field required`, then the request ID.